**Rescuing uncommitted work after Remote Control sessions are lost**

Suppose a machine serving Claude Code Remote Control sessions was offline so long that the server cleaned up its environment, and the terminal now says the sessions ended and can't be resumed. The sessions are gone, but uncommitted changes may survive. Claude Code sometimes lists kept worktrees beneath the message, and when it does, those are the places to pick up unfinished work. To continue working remotely, create a new environment with the `claude remote-control` command.